The canvas-design skill in Anthropic's anthropics/skills repository requires Claude to stress craftsmanship multiple times in the design philosophy, the written aesthetic movement that precedes the artwork. The philosophy must say that the final work should appear to have taken countless hours, to have been labored over with care, and to come from someone at the absolute top of their field. Phrases suggested for repetition are "meticulously crafted," "the product of deep expertise," "painstaking attention" and "master-level execution."